**I learned Claude structured outputs with `client.messages.parse()` in TypeScript. Every other SDK has a `parse` method too, right?**

No, the call that sends a type-based request changes with the language. A type-based request is one where you describe the response as a type in your language and the SDK produces the JSON schema from it. The entry points are:

- **TypeScript:** `client.messages.parse()`.
- **C#:** the generic overload `client.Messages.Create<T>()`, where `T` is your class or record.
- **Java:** `client.messages().create(params)`, with `params` built using `outputConfig()`.
- **PHP:** `$client->messages->create()`.
- **Go:** `client.Beta.Messages.New`.

Go carries a condition the others in this list don't: passing a struct as the schema is in beta, which is why the call goes through `Beta`. The stable `client.Messages.New` in Go takes a raw JSON schema instead.